# Troubleshooting: Claude Code Overlooks a Relevant Skill in a Monorepo

**Symptom.** You start Claude Code at the root of a large monorepo and work across several packages. You then ask for help with API tests, and Claude does not use the `api-testing` skill in `packages/api/.claude/skills/`.

**Possible cause.** Claude decides which skill to use from the names and descriptions of all discovered skills, and it loads full content only for the one it selects. In a root session, the discovered set holds the root skills plus the skills of every subdirectory Claude has touched so far, and this can accumulate into the hundreds. Every name still loads at that size, but some skills lose their whole description. A skill reduced to its name no longer shows the keywords that would tie it to your request.

**Tighten descriptions.** Keep each one brief, and begin it with the words someone would type when asking for that work, such as "writing or modifying tests in `packages/api/`".

**Shrink the list.** Measure which skills are actually invoked:

1. Enable the OpenTelemetry logs exporter.
2. Set `OTEL_LOG_TOOL_DETAILS=1`. Without it, skill names are redacted; with it, they are recorded verbatim.
3. Collect `skill_activated` events. Each invocation is recorded, with the skill in the `skill.name` attribute.
4. Read `invocation_trigger` to see whether a command, Claude, or a nested skill invoked it.

Skills that never show up in these events are the ones to consider consolidating or retiring.